For a quick change to how a law school clinic's student-facing skills are configured, a supervising attorney can edit the practice-area guide directly, because it is ordinary markdown at a well-known location. In Anthropic's legal-clinic plugin that location is `~/.claude/plugins/config/claude-for-legal/legal-clinic/guides/<practice-area>.md`. Hand edits are allowed anytime. The file is originally written by the `/legal-clinic:build-guide` skill, which also makes the `guides/` folder when it is missing.